ABC Legal's Claude Managed Agents fleet was still growing as of Anthropic's August 17, 2026 story. In-flight projects included a service photo reviewer, a PagerDuty triage agent, a daily KPI digest and expanded Tuner loops on existing agents, a Tuner being the weekly agent that drafts prompt or config changes as pull requests. The team was also identifying more "X-as-code" candidates: notification templates, event routing rules and dispatch logic that can be moved into repositories.